A team building with Claude Managed Agents in an AWS setting may find that its self-hosted session can't attach a memory store, and that memory store calls fail with a 400 error when they carry both `agent-memory-2026-07-22` and `managed-agents-2026-04-01`. Memory stores are the beta feature for agent memory that persists between sessions. Both behaviors are documented limits of Claude Platform on AWS, which differs from Amazon Bedrock, where memory store requests use `managed-agents-2026-04-01`.